**`Agent aborted: auto mode classifier request refused by the safety safeguard in headless mode`**

This text can appear in an error result during a non-interactive Claude Code `-p` run with `permissions.denyInsteadOfPrompting` off. It arises when a background subagent requested an action and a separate API safety check blocked auto mode's classifier request because of earlier conversation content. The action can fail with this error instead of being denied, and the subagent keeps going. Everywhere else, including interactive sessions and the main conversation of a `-p` run, Claude Code returns the denial to Claude.